To work out which value a Model Context Protocol (MCP) tool ends up with under the beta MCP connector in the Claude Messages API, check three places in order. Take an `mcp_toolset` with these settings:

```json
"default_config": { "defer_loading": true },
"configs": { "search_events": { "enabled": false } }
```

For `search_events`, its own entry supplies `enabled: false`, and the set-level object fills in `defer_loading: true`. The remaining tools have no entry, so they get `defer_loading: true` from the set level and `enabled: true` from the system. This is configuration merging: `configs` outranks `default_config`, which outranks system defaults.